Sending `user.interrupt` to a Claude Managed Agents (beta) session whose memory store failed to mount on a self-hosted worker puts the session's work back in the queue. Whichever worker claims that work next attempts the mount again. Order matters: correct the underlying problem on the worker host before you send the event, for example by making `/mnt/memory` writable for the worker's user or removing a directory that a killed worker left behind.